# Read-only attributes of an Anthropic telemetry destination

The Anthropic Terraform provider, which is in public beta, includes the resource `anthropic_beta_telemetry_destination`. It represents an OpenTelemetry destination: an OTLP/HTTP endpoint that receives spans from the workspaces it covers. Besides the arguments you configure, the resource exposes six read-only attributes: `created_at`, `delivery_health`, `header_names`, `id`, `state` and `updated_at`.

`id` is the destination's unique ID and has the form `tdst_...`. `created_at` is the time the destination was created. `header_names` holds the names of the registered request headers and nothing more, since header values are write-only and are never returned.

`state` says whether the destination receives deliveries, and Terraform does not change it. After the API disables a destination, you enable it again in the Console or through the API. Running `terraform apply -replace` also produces an enabled destination, but the old one is deleted first, so export stops if the API refuses the new one.

`updated_at` records the last change to the destination's configuration or state. An update that sets a header value always moves it, even if the value is identical to the previous one, and so does an update that changes the workspace list. It stays put when a single workspace is added to or removed from the destination's list, and when `delivery_health` changes.

`delivery_health` holds the most recent delivery results. Its nested `traces` attribute contains three strings about span deliveries. `last_error` is a message describing the most recent failed delivery, `last_error_at` is the time of that failure, and `last_success_at` is the time of the most recent successful delivery. The two error fields are `null` until a delivery first fails, and `last_success_at` is `null` until one succeeds.